**Restoring normal replies after Claude Tag was turned off**

If mentions of `@Claude` in Slack return "Claude Tag has been turned off for your Claude organization", the first repair belongs to an Owner of the Claude organization that the reply points to. The Owner opens `claude.ai/admin-settings/claude-tag` and turns on the switch labeled **Enable Claude Tag in Slack**. A normal answer to the next Slack mention shows that this switch caused the trouble. The message can persist for other reasons, such as a workspace paired to the wrong organization.